**Checking support for machine-to-machine and enterprise auth in MCP**

Machine-to-machine auth and IdP-based centralized access control come from two Model Context Protocol (MCP) extensions, OAuth Client Credentials (`io.modelcontextprotocol/oauth-client-credentials`) and Enterprise-Managed Authorization (`io.modelcontextprotocol/enterprise-managed-authorization`). Their support is not tracked together with MCP's core authorization features; it is recorded on its own. For the most current implementation status, consult the specification of the extension in question and the repository at github.com/modelcontextprotocol/ext-auth, known as `ext-auth`.